The `messages` list on a continue request of a Claude API message thread (beta) isn't compared with what the API already holds for that thread. If you include a message a second time, it can end up in the conversation twice, or the request can fail. One case that returns an error is a continue request whose messages begin with the previous response.